**A teammate told me Anthropic has some sample project about tracking stock with Claude. What is it, and what would I get out of building it?**

Your teammate probably means "Build an agent that thinks across tool calls", one of the thinking examples for Claude Platform. In it, you build a small inventory agent on Claude that combines two features: tool use, and thinking, which is the work Claude does before it answers. The agent reasons between its tool calls and keeps that reasoning from one turn to the next.

Agent work is one of the areas where thinking helps most, along with math, coding and analysis, because the answer depends on steps. One rule applies to any agent of this kind on the Claude API: during a tool loop, you have to store the thinking blocks and send them back.